`clear_tool_inputs` is a setting on `clear_tool_uses_20250919`, the strategy that trims old tool results in Claude API context editing (beta header `context-management-2025-06-27`). It decides whether the parameters of a tool call go away together with that call's result. The default is `false`: only results are cleared, and the calls Claude originally made stay visible in the prompt. In Python, an edit that clears parameters as well is written like this:

```python
edit = {
    "type": "clear_tool_uses_20250919",
    "clear_tool_inputs": True,
}
```